`WebStandardStreamableHTTPServerTransport` is fetch-native, which is why the Managed Agents MCP server quickstart (`managed-agents/mcp-server-typescript` in Anthropic's claude-quickstarts) also works on Cloudflare Workers. Porting the Streamable HTTP server takes two swaps. `process.env` is replaced with `env`, and `Bun.serve` is replaced with:

```ts
export default { fetch }
```